When its queue fills up, the home-built trace receiver at a parcel-locker operator rejects incoming requests with `403`. Every busy period leaves holes in the traces from the operator's Claude-based support agent.

The status code decides what happens next. The Claude API exports OpenTelemetry spans to an endpoint called a destination, and it retries a failed delivery only in these cases:

- a `408`, `429` or `5xx` response
- a timeout
- a connection, TLS or DNS failure
- an invalid address

Other failures, including that `403`, aren't retried. Answering `429` or `503` under load makes the API try the delivery again. Retries come later and only a limited number of times, so a long overload can still lose spans. The receiver shouldn't redirect to a spare server either, because a `3xx` response makes the API disable the destination.